Duplicates remain possible for a careful uploader on Claude Platform's Plugins API. Imagine that a version upload ends in a `5xx`, the list of newer versions shows nothing of yours, and you upload once more. If the original request is stored after all, both copies sit on the plugin as identical versions. Uploading again is still the correct move at that point in the Create a version check. It is the wrong move when a newer version is yours, because you should continue with that one.